**How single sign-on identifies a person in Claude for Government**

Single sign-on in Claude for Government identifies a person by what the agency's identity provider returns. The email address typed at sign-in is not what establishes identity, so entering an alias does not produce a second account. A separate identity in the provider that has its own email address is a different case: it receives its own account when the tenant's routing rules, the rules that put people in organizations, place it.